The database of a neighborhood carpool app stores each rider's `sub`, the identifier from their ID token claims. An engineer debugging one rider's trouble needs to learn which lasting account link, if any, came with last Tuesday's login.

For apps using signing in with Claude (a Claude Platform beta), the answer is on the **User events** tab. Someone with the Admin role opens the app from the OAuth apps page in the Claude Console. The tab shows each sign-in from the last 28 days, with its **Connection ID** when the sign-in has one. That ID identifies the sign-in connection, the link between app and account.

When the `openid` scope was used, the **Identity** field displays the `sub`, so the engineer can match it against the database. Sign-ins older than 28 days fall outside the tab's range.